**I replaced `oneOf` with `anyOf` and still get a 400. What did I miss?**

*The field also has `"type": "object"` and a `description` beside the `anyOf`.*

The swap was right: Claude structured outputs reject `oneOf` with a 400 error, and `anyOf` is the replacement. The remaining problem is the sibling `type`. `anyOf` returns a 400 when it shares a schema object with keywords such as `type` or `properties`. Annotations such as `title` and `description` may stay. Put the type information inside the branches:

```json
{
  "description": "Quantity or a note",
  "anyOf": [{ "type": "integer" }, { "type": "string" }]
}
```

While you're editing, remove any `not`, which returns a 400 too. Some rules differ on Claude 5.5 and earlier models.